Something odd happened in a brewery's batch-tracking tool: last week's saved summary vanished and a newer one sat in its place. The Rust program had been fetching each file Claude created and writing it to disk under whatever name the file arrived with.

The cause lies in how the Anthropic Rust SDK saves downloads from the Files API. A file that Claude created is fetched by its ID with `download`, then written with `save_to`, and `save_to` overwrites `path`. Anything already at that location is replaced. The application should therefore choose the destination itself instead of using the file's own name. The brewery now derives the path from its batch number:

```rust
let path = format!("summaries/batch-{}.txt", batch_number);
client.files().download(file_id).await?.save_to(path).await?;
```

Here `file_id` identifies the file Claude created. No beta header is needed for `client.files()`.